Concrete feedback from teachers was collected during the development of the Claude Academy course AI Fluency for K-12 Educators. To obtain it, the course exercises were tried out directly with teachers in a pilot. The organization that did this piloting was Teach For America, Anthropic's partner on the course.